**Permanently removing a Code Artifact**

Removing a Code Artifact through Anthropic's Compliance API takes every one of its versions with it, and the deletion is permanent. The operation is destructive, and there is no way to undo it. The request names the Artifact in its path:

```
DELETE /v1/compliance/apps/code/artifacts/{artifact_id}
```

This endpoint is called Delete Code Artifact.